# Wait or fall back? Handling a Claude fast mode 429

Fast mode, requested with `speed: "fast"` in the Claude Messages API on models such as Claude Opus 5.5, returns a `429` error when you exceed its dedicated rate limit. You can wait for fast capacity or switch to standard speed.

**Wait when a short pause is acceptable.** This is the default behavior of the Anthropic SDKs. They retry a fast mode `429` up to two times, pausing before each attempt for the delay given in the `retry-after` response header. Fast mode rate limits replenish tokens continuously, so that pause is typically short, and the request succeeds once capacity is available.

**Fall back when you prefer not to wait.** Set the retry count to `0` on the first fast request so that it fails at once, catch the rate limit error, and resend without `speed: "fast"`.

**Weigh your prompt cache.** Requests at different speeds do not share cached prompt prefixes. Moving from fast to standard speed is therefore a cache miss, which counts against falling back when your requests depend on a long cached prefix.

**Check your platform.** Claude in Microsoft Foundry sets speed by deployment, and fast requests leave out `speed`. To fall back there, send the retry to a deployment of the standard model, for example `claude-opus-5-5` instead of `claude-opus-5-5-fast`.

Both strategies depend on the retry setting, whose name varies by SDK:

| SDK language | Retry setting |
| --- | --- |
| Python | `max_retries` |
| TypeScript | `maxRetries` |
| PHP | `maxRetries` |
| Java | `.maxRetries()` |
| C# | `MaxRetries` |
| Go | `option.WithMaxRetries()` |
| Rust | `.max_retries()` |